**I assumed the `talent-scan` command in the claude-cookbooks chief of staff agent was a Python script. Is it?**

No, it is a Markdown file, `talent-scan.md`. It opens with front matter, a block of metadata placed between two `---` lines, and that block holds exactly two fields: the command's name and a one-line description.

```markdown
---
name: talent-scan
description: Scan the talent market for specific roles and provide hiring recommendations
---
```

Everything after the closing `---` is the prompt body, written as plain-language instructions. The body starts by handing the job to the recruiter subagent, then gives a numbered list of items to analyze and a bulleted list of topics for recommendations. The file contains no Python code.